**Q: If I build a "problem-first" skill, the user just says what they want done and the skill works out the tool calls. Have I got that right?**

Yes. In Anthropic's "The Complete Guide to Building Skills for Claude," a problem-first skill starts from a need, and the example given is "I need to set up a project workspace." The skill then orchestrates the right MCP calls, meaning calls to the tools of connected services, in the right sequence. The guide sums up the division of labor as: "Users describe outcomes; the skill handles the tools."

The contrasting approach is tool-first, where the starting point is a connection the user already has and the skill teaches Claude how to use it well. According to the guide, most skills lean toward one of the two.